**Running Claude Sonnet 5 at `low` effort. I asked it to bold the warning in step 1 of my install guide, and the warnings in steps 2 through 6 stayed plain. Why?**

It did exactly what the prompt said. Claude Sonnet 5 reads prompts literally: an instruction about one item is not silently extended to similar items, and requests you never made are not inferred. This behavior is most pronounced at lower effort levels, which includes your `low` setting.

To get broad application, write the scope into the prompt. A general-purpose version is:

```text
Apply this formatting to every section, not just the first one
```

For your guide, say "Bold the warning in every step, not just step 1."